Some hook decisions in Claude Code call for judgment, such as whether the requested work is finished, and a fixed shell rule doesn't capture them. For these, a Claude model can decide: it receives the prompt you wrote plus the hook's input data and answers with nothing more than a JSON verdict, `"ok": true` or `"ok": false`. You can pick another, more capable model through the `model` field. Such a handler is called a prompt-based hook and is declared like this:

```json
"type": "prompt"
```